# Lab exercise: three agents, three `model` objects

**Setup.** You need a Python SDK `client` for Claude Managed Agents (beta). An agent's `model` accepts either an ID string or an object, and each part of this lab uses the object form to set one option.

## Part 1: effort

```python
agent = client.beta.agents.create(
    name="Coding Assistant",
    model={"id": "claude-opus-5-6", "effort": "high"},
    system="You are a helpful coding agent.",
)
```

The five level strings are `low`, `medium`, `high`, `xhigh` and `max`. Rewrite the call with the other accepted spelling, replacing `"high"` with the object `{"type": "high"}`.

## Part 2: speed

```python
agent = client.beta.agents.create(
    name="Fast assistant",
    model={"id": "claude-opus-5-5", "speed": "fast"},
    system="You are a helpful assistant.",
)
```

This turns on fast mode for an agent running Claude Opus 5.5. Before adapting the call to another model, confirm that the model supports fast mode on Claude Managed Agents. Fast mode is billed at premium pricing, so account for that before you run sessions with this agent.

## Part 3: inference geo

```python
agent = client.beta.agents.create(
    name="Geo-pinned assistant",
    model={"id": "claude-opus-5-6", "inference_geo": "us"},
    system="You are a helpful assistant.",
)

print(f"Inference geo: {agent.model.inference_geo}")
```

The agent is now pinned to US inference, and the printed value comes from the `model` object in the response.

## Check your understanding

1. *Where does `effort` go?* Inside `model`, next to `id`.
2. *What two things should you know before sending `"speed": "fast"`?* The model has to support fast mode on Claude Managed Agents, and the pricing is premium.
3. *How would you alter the pin from Part 3 next week?* Update the agent's `model` object, which is the route for both changing and clearing it.